Archived projects in claude.ai keep editable project tags, the labels such as `cost_code` that Claude Enterprise reports group by. The Admin API (project tags beta, eligible organizations) reads and sets them with the usual request, shown here in the Python SDK:

```python
import anthropic

client = anthropic.Anthropic()

project_tags = client.beta.organization.apps.projects.tags.update(
    "claude_proj_01KGp4eZNug9ri4kE35RSppq",
    tags={"cost_code": "CC-2075"},
)
```

The call is identical whether or not the project is archived. Deletion has a different result: requests for a deleted project return a `404` error.